A bookkeeper promoting her practice on LinkedIn keeps several similar layouts in Canva and wants to be sure the campaign uses the right one.

With the canva-creator skill from Anthropic's small-business plugin, Claude settles the template once per session and reuses it across rows, unless the calendar mixes asset types. The lookup depends on her Canva plan. On Enterprise, Claude calls `GET /v1/brand-templates`, filtered by asset type. On Pro or Teams, it searches her designs by the template's name:

```
GET /v1/designs?ownership=any&query={template name}
```

From those results Claude shows her the top 3 and waits for her to confirm one before generating anything. The manual choice fits those plans: the skill notes that Pro and Teams have no autofill API and require selecting a template from the user's library.